An architecture practice keeps project briefs in Notion and wants its Claude Managed Agents assistant to read them through Notion's hosted MCP server. The developer has an OAuth access token and its expiry time on a sticky note and no idea what form to submit them in.

They belong in an MCP OAuth credential inside a vault, Anthropic's managed credential store, added with `client.beta.vaults.credentials.create(...)`. The credential has a `display_name` and an `auth` object:

```json
{
  "display_name": "Notion (project briefs)",
  "auth": {
    "type": "mcp_oauth",
    "mcp_server_url": "https://mcp.notion.com/mcp",
    "access_token": "<current access token>",
    "expires_at": "2026-04-02T14:00:00Z"
  }
}
```

`mcp_server_url` ties the token to the server, and `expires_at` is a timestamp. An optional `refresh` block inside `auth` enables automatic renewal; as shown, without it, access ends at expiry. A Notion `ntn_` integration token is for the REST API and will not work here.